Thirty real sessions from a crossword-construction tool on Claude Opus 5.5 are frozen and ready, but the developer has no grading system and little budget. The goal is to test a history-handling fix that may alter answers.

A minimal eval for preserved thinking (the Claude API check that replayed `thinking` blocks match their original conversation) needs two more parts. The first is a per-conversation judgment, using whichever method is cheapest for the workload: golden outputs to diff against, a short rubric, or an automated checker. For crosswords, a script that confirms the words fit the grid could serve as the checker. The second is a runner that replays one configuration and reports pass rate beside break share, the share of conversations whose reasoning was invalidated. The eval has three arms, and they are approved together as one budget.